**Both `active` and `draining` sound like data is moving. What do they really tell me about a customer-owned bucket?**

They describe which workspaces point at the bucket. In Enterprise Frontier Safeguards (EFS, in beta), these are `status.type` values of an External Storage, Anthropic's record of your bucket. `active` means at least one workspace is set to use it. That setting proves nothing about delivery, because **Active** can show before a single object arrives; look for new objects under `slab/` to confirm that Sealed Safety Data is stored. `draining` means no workspace uses the bucket now, although at least one did earlier. A draining bucket is not ready for deletion: keep the bucket, and keep Anthropic's access to it.